**Overlapping membership changes in the Claude API**

A request to the Claude API's Organization endpoints can arrive while a different change to the organization's members is still underway. In that situation the API can answer with HTTP status 409, and the caller should wait for the in-progress change to finish and then send the request again. The error code that names this conflict is `concurrent_membership_change`, described by `ConcurrentMembershipChangeErrorDetails`.